Each exhibition hall that a trade-show organizer manages has its own floor-plan server, and the list that Claude can reach grows with every event. After the latest batch of additions, the log reports `exceeds limit 100`.

The organizer has passed the route limit of a Claude Enterprise MCP tunnel. A route maps a name, used as the subdomain in a connector URL, to an MCP server, and the tunnel client logs this message when the routes go over the limit. Three options are available:

1. Remove routes, for example those for shows that have ended.
2. Move some routes to another tunnel.
3. Ask the Anthropic account team about the route limit.

A second tunnel counts toward a separate cap: claude.ai reports when an organization reaches its limit of 10 tunnels.